**MacOS-MCP and UV**

MacOS-MCP, an MCP server that connects AI agents to macOS, uses the UV package manager to run its package in a managed Python environment. Under its UV requirement, the Claude marketplace listing gives this installation command:

```
curl -LsSf https://astral.sh/uv/install.sh | sh
```

For detailed installation instructions, the listing refers readers to the UV documentation at docs.astral.sh/uv.